Pushing changes to workflow files is made possible by the write permission on workflows, which an installation on github.com can grant to the GitHub App that PR Steward acts as. Other permissions that an installation can grant are write on Actions and read on checks and statuses. The base set covers reading and writing contents, issues, and pull requests. Together these make up the GitHub permissions of PR Steward, the pull request agent, for sessions in an Anthropic-hosted environment.